# Review comments on a rollout plan for Claude Enterprise pooled group budgets

An administrator drafted a plan for pooled group budgets, which are in beta on Claude Enterprise plans. A colleague reviewed it line by line.

**Plan: "Use pooled budgets in place of per-member limits."**
They are different controls. A group spend limit applies to each member separately, giving everyone the same monthly limit. A pooled budget is one amount shared by the whole group, added on top of each user's own monthly spend limit. The group must already have a monthly spend limit, and removing that limit removes the pooled budget too.

**Plan: "Turn it on for all groups at once."**
A single team with a clear owner is a better first choice. Confirm that the group exists in Organization settings > Groups before you begin.

**Plan: "Script the amounts through the Admin API."**
The beta doesn't allow this. Pooled budgets can only be managed in Organization settings and aren't available through the Admin API.

**Plan: "Give each team lead Billing access to their own group's pool."**
Pooled budgets are set in Organization settings > Usage by Primary Owners, Owners, and custom roles with the Billing permission set to "Can manage." That permission applies across the whole organization, so a lead who can edit one group's pooled budget can edit every group's pooled budget.

**Plan: "Select 'Paused' to stop a team from spending its pool."**
"Paused" keeps the amount but stops enforcing it until someone selects "Set amount" again. To freeze the group so that members can no longer spend from that pooled budget, set it to $0. To remove the pool, select "No pooled budget."